**How would I approve a higher-limit request from Python without Anthropic emailing the member? First time using the Claude Enterprise admin endpoints.**

Pass `suppress_notification=True` to `approve`. By default, Anthropic emails the member when their spend limit increase request is approved, and that flag turns the email off for the call. Here is the Spend Limits API call in the Python SDK:

```python
import anthropic

client = anthropic.Anthropic()

increase_request = client.beta.organization.spend_limits.increase_requests.approve(
    "slir_01AbCdEfGhIjKlMnOpQrSt", amount="75000", suppress_notification=True
)
print(increase_request.status)
```

The first argument is the request ID. `amount` is the new limit that you choose, in minor currency units: `"75000"` is $750.00 USD. Your primary owner creates the required Enterprise Admin API key in claude.ai, and it needs `write:spend_limits`. Only Claude Enterprise organizations have this API.